Artifacts in a Claude Enterprise organization with customer-managed encryption keys (CMEK) can be shared inside the organization but not publicly. Their content, in conversations and in the **Artifacts** tab, is encrypted with the customer's key. Covered types are Claude Design, Claude Slides, Claude Docs, Claude Data, Claude Motion, Claude Sheets, Claude Whiteboards, and design systems, which are in beta. Data from the standalone Claude Design app at claude.ai/design, now retired, might not be encrypted under that key.